Wanting to lock a customer-managed encryption key (CMEK) to one AWS account is reasonable, but on Claude Platform on AWS the account ID goes inside an ARN pattern. A source ARN is the only source value that Anthropic passes when it uses your AWS KMS key. For that reason the key policy relies on `aws:SourceArn`, whose value contains your account ID, and you shouldn't add `aws:SourceAccount` alongside it. Restrictions based on IP address shouldn't appear in the policy either.